A backend developer who has just started using Claude Code wants to see how other people fill in its configuration file before writing her own. The GitHub repository anthropics/claude-code-playground has a place for this: the `claude-code/settings/` directory. It holds example `settings.json` files and fragments, and they cover permissions, environment, hook registration, and model and tool preferences.

She should read them as samples of individual practice. The `claude-code/` directory collects how people on the team actually configure Claude Code, and its README says of all its entries: "These are personal setups shared as-is, not recommendations." For the full reference, the directory's README points to the Claude Code settings documentation at https://docs.claude.com/en/docs/claude-code/settings.